Inheritance decides which key protects a backup or a snapshot on Claude Platform: it takes on the customer's key, the same one that encrypts the covered data. That covered data includes whatever the Skills API and the Batch API keep at rest. An organization gets this behavior by setting up CMEK, meaning customer-managed encryption keys.